A user might write "40 feature requests, how do I prioritize", or ask "what should we build next", or say "customer wants a custom feature, build it". Each is a question about ordering features or a roadmap, however casually it is phrased. In SuperMe, a plugin listed in the Claude marketplace on claude.com, the skill intended for such prioritization questions is `choose-what-to-build`.